**I've heard Claude Design grew out of having Claude write HTML. Is that right? Isn't HTML just for websites?**

That is right. Nate Parrott, the Anthropic product designer who built Claude Design, says the answer he eventually stumbled onto was that "Claude is really good with HTML." He grants that people think of HTML as the format for websites, but he sees it as a rich, interactive visual medium as well. In his view, whatever can be made as a slide deck, a video file or a PDF can also be made as a web page. Acting on that, he prompted Claude to produce HTML and built a split-view interface around it, with the chat on the left and the output on the right.